For 24 hours, each piece of a Snowflake SQL API v2 result can be retrieved on its own, and it does not change. These pieces are called partitions. The first, numbered 0, arrives within the `200` response; later ones are requested by adding `?partition=N`, come back gzip-compressed, and hold `data` without any metadata. According to the snowflake-api skill's reference in Anthropic's claude-tag-plugins repository, the array that lists them, one entry each, is `partitionInfo[]`.